Lin is a data scientist who does everything in Python. She would like to type questions about her lab's Postgres database in ordinary language, and she wants to be certain that no experiment records get overwritten.

The Python Claude Agent SDK connects to Postgres through DBHub, a Model Context Protocol (MCP) server. She describes the server in `ClaudeAgentOptions` and allows its SQL tool:

```python
from claude_agent_sdk import ClaudeAgentOptions

options = ClaudeAgentOptions(
    mcp_servers={
        "postgres": {
            "command": "npx",
            "args": ["-y", "@bytebase/dbhub", "--config", "dbhub.toml"],
        }
    },
    allowed_tools=["mcp__postgres__execute_sql"],
)
```

She passes these options to `query()` along with her prompt. The protection comes from `dbhub.toml`, the config file named in `args`: it sets `readonly = true`, so `execute_sql` rejects writes. Left unrestricted, that tool runs any SQL the agent produces.